A laundromat chain's Claude stain-removal helper is graded per question on correctness. Its developer also computes one whole-run figure, the share of fabric types covered, and writes both numbers into each round's summary. Only the coverage figure seems to matter; editing the correctness number changes nothing.

The hillclimb report behaves that way by design. In `state.json` (schema `hillclimb/v2`), a variant's `metrics` map, from metric id to number, is for summary-only metrics. Any metric that appears in `examples[].results` is derived by the UI from those rows, and a value for it in the map is ignored. The map should therefore hold just the whole-run figure:

```json
{ "id": "v1", "metrics": { "fabric_coverage": 0.8 } }
```

The correctness score changes only when the per-example results change.